Filling out an internal ticket about a catering company's menu-planning agents, a developer reaches a field asking which beta opt-in the team's agent listing uses. Nobody ever typed one, so searching the scripts turns up nothing.

The value is `managed-agents-2026-04-01`. The `ant` CLI, Claude Platform's command-line tool, sends it in the `Anthropic-Beta` header when it runs `ant beta:agents list`. It is absent from the scripts because agents are a beta resource, and commands in the `beta:` namespace attach the appropriate beta header on their own.

The developer can confirm it by printing the HTTP request to stderr:

```bash
ant --debug beta:agents list
```

```text
Anthropic-Beta: managed-agents-2026-04-01
```

A script would name a beta header itself only when overriding the default with `--beta <header>`, such as to opt into a different schema version.